Half the claude.ai project IDs in an architecture studio's job tracker begin with `claude_proj_` and the rest with `chan_`. The developer who labels projects with job codes has started writing a second code path for the `chan_` group.

One path is enough. The Admin API project tag endpoints, in beta for eligible Claude Enterprise organizations, accept both kinds of project. A classic project bundles chats and has a `claude_proj_` ID. A project in the new projects experience is one ongoing conversation in which Claude coordinates related work, and its `chan_` ID goes in the same position. In the Python SDK:

```python
client = anthropic.Anthropic()

def set_cost_code(project_id, code):
    # project_id starts with "claude_proj_" or "chan_"
    return client.beta.organization.apps.projects.tags.update(
        project_id,
        tags={"cost_code": code},
    )
```

Here `cost_code` is a tag key that an organization owner created. Some projects still answer with a `404` error, for example those protected with trusted devices.